**Turned on prompt caching with Claude Opus 4.7 and my first request cost more than usual. Wasn't caching supposed to save money?**

The savings come from reads, and a first request writes. On Claude Opus 4.7, putting tokens into the prompt cache is priced above the base input rate of $5 per million tokens (MTok): a 5-minute cache write is $6.25 / MTok and a 1-hour cache write is $10 / MTok.

A cache read on Claude Opus 4.7 is $0.50 / MTok, or 10% of its base input price. For a 100,000-token prompt, normal input costs $0.50, a 5-minute write costs $0.625, a 1-hour write costs $1.00, and each read costs $0.05. The 10% read rate is this model's figure, and several other Claude models use a different percentage.